The headers `x-should-retry` and `retry-after` answer two separate questions for the Anthropic TypeScript SDK. The first, which carries `true` or `false`, settles whether a Claude API request is tried again. When a response includes it, the SDK obeys the header and not the status code. The second settles the timing: the SDK pauses between attempts for as long as `retry-after` says, or else applies a short exponential backoff, meaning waits that grow from one attempt to the next.